**An editable document with summary, metrics and recommendations**

Someone preparing for an executive meeting may need the key takeaways up front, tables that flag metrics visually, a look at each customer segment, an account of trends, and concrete next steps. All five elements come in one downloadable file that the user can edit afterward. That file is the sales report Claude produces in Claude.ai after analyzing performance data from a connected CRM system such as HubSpot.